**"One round at a time" and "N rounds"**

"One round at a time" and "N rounds" are the alternatives to the recommended "until plateau" mode in `/claude-api hillclimb`, the workflow that improves a Claude app against a fixed eval. The first follows a four-part cycle: propose a change, run the eval, report, ask again. It is the mode for steering each change. The second runs a number of rounds that the user types in, reports, and then asks whether to continue.